If your network traffic passes through a TLS-inspection proxy, put that proxy's root certificate into your operating system's trust store so that Claude Code trusts it. The OS store is the right place because Claude Code reads it by default, alongside the set of Mozilla CA (Certificate Authority) certificates that ships with the product. Those two sources together are Claude Code's default CA certificate store.